**I assumed the demos in Warp's webinar about self-improving agents were all coding tools. Is anything outside engineering shown?**

That assumption is mistaken. The on-demand webinar "How Warp builds self improving agents on Claude" has live demos that include two of Warp's agents. The first is Warp's PR review agent. The second is a social listening bot, which Warp uses to bring agentic workflows into community management. Both appear in the webinar's listed learning topics under "Deep dives: PR review agent and social listening", so the community management example is a named part of the session alongside PR review.